# Decision Guide: Where to Take Work That `/ip-legal:fto-triage` Declines

The `/ip-legal:fto-triage` skill, part of the ip-legal plugin in Anthropic's claude-for-legal repository, takes a first look at patents that might block a product (freedom to operate, or FTO). Several neighbouring tasks fall outside it.

**If you need new patent claims written:** go to prosecution counsel. The plugin does not draft patent claims.

**If you need to know how much money is at stake:** engage an expert. The skill does not assess damages exposure and describes damages modeling as an expert's job.

**If the issue is a trade secret or a trademark:** run `/ip-legal:infringement-triage` with the right mode.

**If you want to know whether a patent is valid:** the triage will not settle it. It may note known proceedings before the PTAB (Patent Trial and Appeal Board), but it gives no opinion on novelty, obviousness, § 112, § 101, or enablement.

**If you need a professional for US patent work:** the skill says a registered patent attorney or patent agent is required. Not every lawyer is registered. The USPTO Office of Enrollment and Discipline maintains a directory.

**If the work is outside the US:** consult the relevant patent office register, such as the EPO or UK IPO.

**If you have no one to call yet:** the skill names a professional regulator's referral service as a starting point.

| Jurisdiction | Referral starting point |
|---|---|
| US | State bar |
| England & Wales | SRA or Bar Standards Board |
| Scotland, Northern Ireland, Ireland, Canada, Australia | Law Society |
| Elsewhere | The jurisdiction's equivalent |

Whichever service you contact, ask specifically for registered patent counsel.